**Q: Messages between my Claude Code sessions sometimes never show up. Is there any way to know when one is being held?**

Yes. Claude Code 2.1.328 (November 19, 2026) added three signals about held cross-session messages, meaning messages that one session sends to another:

- A warning appears when a message from a session that skips permission prompts may be held and dropped by a cloud session.
- In VS Code, a notice appears when a message from another session is held, with a link to the settings file that can allow it.
- In `claude -p` text output, stderr says when a message from another session is held or dropped, and how to allow it.

For scripted runs, read stderr or you will miss that note.